Graduate student Ilse runs her lab's data portal on Railway. After a change, one service kept failing, and she suspected the fix meant several steps: look at the service, work out the cause, and adjust its configuration. Infrastructure is not her field.

The Railway connector in the Claude marketplace has a tool for complex, multi-step operations of this kind, called `railway-agent`. It is a conversational bridge to Railway's own infrastructure agent, so the agent on the other end belongs to Railway. That agent can inspect services, diagnose failures, and apply configuration changes on the user's behalf. Ilse can describe the failing service to Claude and ask it to use `railway-agent`. Because the agent can change configuration, the connector's limits are relevant: destructive actions require explicit confirmation, and the work stays within what her Railway account can access.